**Questions and answers: the two Amazon Bedrock paths to Claude**

*What is Claude on Amazon Bedrock?*
It is Claude served by Amazon Web Services (AWS). Because AWS does the serving, AWS stays the sole data processor. Anthropic's on-demand webinar "Enterprise Transformation with Claude on AWS: Paths to Production" lists it as a path that teams build on.

*For whom does a sole data processor matter?*
Anthropic names three cases: regulated industries, strict data residency (requirements about where data is kept), and VPC-isolated workloads, meaning workloads isolated within a virtual private cloud.

*What is Claude Desktop on Amazon Bedrock?*
This path uses the Claude desktop app, pointed at the company's own Amazon Bedrock. With that arrangement, prompts and outputs stay inside the company's AWS boundary.

*How do the two differ?*
One is something to build on and the other is an app to deploy. Claude on Amazon Bedrock serves Claude from AWS for what a team builds, while Claude Desktop on Amazon Bedrock connects an existing desktop app to the Bedrock that the company owns.

*Must a company settle on only one path?*
According to the webinar, most enterprises end up running more than one path to Claude on AWS. The session explains why, and it matches paths to workloads. It also shows Claude Code live on each path and covers real customers: the choices they made, the problems they were solving, and what shipped.